**The web tool entries of the Managed Agents toolset**

Claude Managed Agents (beta header `managed-agents-2026-04-01`) gives an agent two web tools, `web_search` and `web_fetch`, through the agent toolset `agent_toolset_20260401`. Each tool is configured by an entry in the toolset's `configs` array. Beyond `enabled` and `permission_policy`, these entries take four settings.

Two of them are domain lists and work on both tools. `allowed_domains` names the only hosts the tool can reach, and `blocked_domains` names hosts it cannot reach. The Java and PHP SDKs spell them `allowedDomains` and `blockedDomains`, while C# and Go use `AllowedDomains` and `BlockedDomains`. One entry holds one kind of list. An entry that sets both is refused with a 400 `invalid_request_error` whose message includes `Only one of allowed_domains or blocked_domains may be set.` The limit is per entry, so an allowlist on search can sit beside a blocklist on fetch.

The other two settings each belong to a single tool. `max_content_tokens` is for `web_fetch`: it is a positive integer that caps how much fetched page content enters the context. `user_location` is for `web_search`: it localizes results, and it is an object with the same fields as the `user_location` parameter of the Messages API.

At runtime the two tools react differently to a site that their list excludes. `web_search` leaves such results out. `web_fetch` hands the agent an error result for the URL: the `agent.tool_result` event carries `is_error: true`, and its content names the error code `url_not_allowed`.